The owner of a bicycle repair shop finds it handy that Claude can save facts for later. He is about to ask it to remember the login for his parts supplier, the shop's card number and a regular customer's home address.

He should save none of the three. The marketplace listing for the Configure Memory plugin tells users to keep passwords, payment and health details, government IDs and other people's private information out of their Configure profile, the memory that goes with them between AI assistants. The supplier login contains a password, the card number is a payment detail, and the address is someone else's private information. Whatever he asks Claude to save is sent to Configure. If something unsuitable is already stored, he can delete it at configure.dev.